Early-stage life sciences R&D can involve searching the literature, analyzing genomics data and prioritizing targets. For researchers who want to speed up that preclinical work with Claude, the Claude marketplace lists a plugin that links to research tools and databases for those three tasks. That plugin is named Bio Research, and its marketplace page offers an "Add to Claude" link.